**Q: Odd thing: the scores I get from `retrieve_advanced` are always 1.0, 0.5, 0.333 and so on, even after I change the weights. Bug?**

That's how the function is written. In the Claude Cookbook guide "Enhancing RAG with contextual retrieval" (September 13, 2024), the Python hybrid search function `retrieve_advanced` uses the weighted semantic plus BM25 sum only for ordering. It sorts chunks by that fused score, highest first, with `doc_id` (`x[0]`) and `original_index` (`x[1]`) as tie-breakers, and then overwrites every score according to final position:

```python
sorted_chunk_ids = sorted(
    chunk_id_to_score.keys(), key=lambda x: (chunk_id_to_score[x], x[0], x[1]), reverse=True
)
for index, chunk_id in enumerate(sorted_chunk_ids):
    chunk_id_to_score[chunk_id] = 1 / (index + 1)
```

The results are the first `k` entries, `sorted_chunk_ids[:k]`. Read the returned `score` as a final rank; the weighted sum is no longer in it.